`allowed_hosts`, an array inside `networking` on an `environment_variable` vault credential in Claude Managed Agents (beta), determines the outbound hosts for which the secret may be substituted. Use `"type": "limited"` with a specific list, as in this Python SDK `auth` entry:

```python
"networking": {
    "type": "limited",
    "allowed_hosts": ["api.notion.com"],
},
```

Use `"type": "unrestricted"` if the caller reaches domains that you can't enumerate ahead of time. Limiting domains is strongly recommended for security, since it stops the key from ever being shared with unauthorized hosts.